Timing and strictness decide whether issuer checking protects a Model Context Protocol (MCP) client. The client needs to know which issuer it expects ahead of the redirect to the authorization server, and it needs to compare the `iss` value in the response as a plain string that matches exactly. These two properties underpin protection against mix-up attacks, where a response gets associated with the wrong authorization server. Both are stated as dependencies of the mitigation in SEP-2468, created 2026-03-25.